**Q: I'm new to the cowork-plugin-customizer skill. My guess is that a `search_mcp_registry` result is just a name and a link. Is that all I get?**

No, there is more. In the cowork-plugin-customizer skill from Anthropic's anthropics/knowledge-work-plugins repository, `search_mcp_registry` is the tool that searches the MCP directory for connectors, and each result has six fields:

- `name`: the MCP display name
- `description`: a one-liner description
- `tools`: the list of tool names the MCP provides
- `url`: the MCP endpoint URL, which is the value to use in `.mcp.json`
- `directoryUuid`: the UUID for use with `suggest_connectors`, the tool that displays Connect buttons
- `connected`: a boolean for whether the user has this MCP connected